**Just curious how this works under the hood: once a Claude prompt cache entry expires, does anything hang around?**

The cached data is promptly deleted after expiry. Under the zero data retention (ZDR) eligible handling of prompt caching, your prompts and Claude's outputs are not stored. What is held are KV (key-value) cache representations and cryptographic hashes of the cached content. They stay in memory for the cache TTL, the entry's lifetime, which is a minimum of 5 minutes for the standard cache or 1 hour for the extended one. Deletion is prompt, though not immediate.

Exceptions exist. ZDR restrictions apply to Covered Models, and raw text can be stored when a model's own data retention requirements apply, or where needed to comply with law or combat misuse. The applicable endpoint is `/v1/messages`.